**`configs` elements as a discriminated union in the Claude SDKs**

The `configs` array of the Claude Managed Agents toolset (`agent_toolset_20260401`, beta) holds per-tool overrides, and the SDKs give its entries a union type. That union has one member for every built-in tool, such as `bash`, `grep` or `web_fetch`, and the `type` field is the discriminator. C# and Go spell the array `Configs` and the discriminator `Type`. Where an SDK takes typed values instead of plain dictionaries or hashes, the union itself is the array's element type, and each entry is constructed from the member type for its tool.